Writing a custom parser for a proprietary format is the last thing the two-person team behind a sailing-weather app wants. They would also prefer to compute proofs about Anthropic's access records on their own machines instead of accepting a server's verdict.

Claude Platform's Access Transparency transparency log suits both wishes, because it follows C2SP tlog-tiles (https://c2sp.org/tlog-tiles). That open specification serves an append-only log as signed checkpoints plus static, cacheable tiles, which are pieces holding the log's hashes and entries. Clients can fetch the hashes and compute every proof themselves. Tooling built for the standard can parse the log's checkpoints, tiles, and proofs, so the team can start from existing tlog-tiles tooling.

They read the log through the Compliance API with their Activity Feed key and scope. It is in beta, so endpoints and response shapes can change, and Access Transparency is available to eligible customers.